**My app lets people pick a model from a dropdown, and I'd like to show a little notice if that knocks the session out of auto mode. How would I even know that it happened?**

Watch for a status message. When a Claude Agent SDK session in auto mode (the `auto` permission mode, where a classifier model reviews actions) is switched to a model that auto mode doesn't support, the session drops to `default` mode and your application sees a `system` message. Its subtype is `status`, and its `permissionMode` is set to `"default"`. Show your notice when that message arrives after a model switch.

This applies to switches made with `set_model()`, `setModel()`, or `applyFlagSettings()`, and the change to `default` mode requires Claude Code v2.1.299 or later.